# How to Bring a Proposal to the MCP Interceptors Working Group

Interceptors are planned components of the Model Context Protocol (MCP) that validate or transform context operations. These steps follow the MCP Interceptors Working Group charter dated 2026-04-21.

**1. Review the experimental work.** Open the GitHub repository `modelcontextprotocol/experimental-ext-interceptors`, which is the experimental extension repository for interceptors.

**2. Check the proposal against the exclusions.** A change to the transport-layer wire format or to the session model belongs to the Transports WG. Middleware or proxy infrastructure of a general-purpose kind is excluded where it goes beyond the needs of the MCP protocol. Client-specific hook implementation details are excluded as well.

**3. Classify the change.** The approval path depends on what you are asking for.

- A technical design question inside the group's scope is settled by consensus of the working group.
- An additive change to the specification starts with that consensus and then goes to the Core Maintainers for approval.
- A breaking or fundamental change follows the same path and adds wider review.
- A request to expand the group's scope requires Core Maintainer approval.

**4. Prepare for the working session.** The group meets biweekly for 60 minutes, and the session is set aside for technical discussion and proposal review.

**5. Expect the leads to set priorities.** WG Leads handle meeting logistics and proposal prioritization on their own authority. They can also triage and close in-scope SEPs (specification proposals such as SEP-1763), with a documented rationale.